**I assumed NumbersGame MCP's create tools were only for transactions like invoices and bills, not things like customers or accounts. Is that so?**

That assumption is too narrow. The record-creation tools that the Claude marketplace lists for NumbersGame MCP, which connects QuickBooks Online and Xero to Claude, include both kinds:

```
create_account
create_bill
create_bill_payment
create_class
create_credit_memo
create_customer
create_department
create_deposit
create_employee
create_estimate
create_invoice
create_item
create_journal_entry
create_payment
create_purchase
```

Alongside transaction tools such as `create_invoice`, `create_bill`, `create_deposit` and `create_journal_entry`, there are tools for accounts, classes, customers, departments, employees and items. Payments have two entries, `create_payment` and `create_bill_payment`.